**Does the Anthropic-operated Claude offering on Google Cloud have `us` or `eu` style hosts, like the ones on Agent Platform?**

Those hosts belong to the other offering. Claude Models on Google Cloud (Anthropic managed) has the location `global`, and its requests go to `claude.googleapis.com`.

Claude Models on Google Cloud (Google managed) is the one with a choice of endpoint type: global, multi-region, or regional. Its Agent Platform hosts are:

```
aiplatform.googleapis.com
aiplatform.us.rep.googleapis.com
aiplatform.eu.rep.googleapis.com
{region}-aiplatform.googleapis.com
```

In the last pattern, `{region}` is a placeholder for the region name. A design that calls for a multi-region or regional endpoint points to the Google managed offering, which also has a global endpoint.